**If we refuse every file whose Purview label can't be read, what exactly gets caught and what slips by?**

That case is the `unreadable` answer in an Inference hooks file frame (Claude Enterprise, file checks in beta): the file can hold a label, but Anthropic couldn't read one. Denying it in your AI security server blocks old Office files with no label. It also blocks encrypted newer Office files and PDFs that need a password or key when they have no readable label, and files with any other `unreadable` reason, such as damaged ones. It is not a complete encryption filter. A PDF that opens with no password normally gives `found`, and an encrypted ZIP file normally gives `not_applicable`, so neither reaches your `unreadable` branch.